To run Claude Opus 4.8 at 2.5 times its normal speed, developers on the Claude API could use fast mode as of May 28, 2026. That was the day Anthropic's changelog, in an entry labeled Beta, reported that fast mode had gained support for Opus 4.8. Two conditions came with the 2.5x figure at the time of the announcement: the offering was still a research preview, and it was available only through the Claude API.